Every quarter, a robotics lab's operations lead asks the programmers to guess how much of the Claude Code bill is theirs, and the guesses never add up. The Usage and Cost Analytics API (in beta) can supply the real split. Its cost endpoint, `GET /v1/organizations/analytics/cost`, takes a filter that keeps only Claude Code, `products[]=claude_code`, and a grouping by the identity behind each request, `group_by[]=actor`:

```bash
curl --globoff "https://api.anthropic.com/v1/organizations/analytics/cost?\
starting_at=2026-09-01T00:00:00Z&\
ending_at=2026-10-01T00:00:00Z&\
products[]=claude_code&\
group_by[]=actor" \
  -H "anthropic-version: 2026-10-21" \
  -H "anthropic-beta: analytics-usage-cost-2026-08-24" \
  -H "x-api-key: $ANTHROPIC_API_KEY"
```

A Claude Console organization sends an Admin API credential, and a Claude Enterprise organization sends a key with the `read:analytics` scope. Since one request spans at most 31 days, the quarter takes several requests.